`--allow-account-switch` lets `claude -p` continue a session that belongs to another account or API key. It relates to a change that Claude Code 2.1.341 listed as rolling out, under which `claude -p` stops before continuing such a session. An environment variable is the alternative to the flag:

```
CLAUDE_CODE_DISABLE_ACCOUNT_DIALOG=1
```